A finding counts only when it comes with a failing test that the crew's own code runs, and a fix counts only when it passes that test. Under this rule, plain code determines what stands in an agent-driven code review whose find, prove, fix and review steps have their own agents and prompts. The design is built on the Claude Agent SDK and published in Claude Quickstarts (anthropics/claude-quickstarts on GitHub) as the Pull Request Review Crew.